A developer reviewing a .NET project may need to confirm whether its Claude API traffic is on `2026-10-21`. That date-shaped string is an API version, and every request to the Claude API uses one. For C# code, the answer lies in the package reference, because the official client picks its API version according to its own major version. The release to compare against is 13.0.0 of the `Anthropic` NuGet package: the Anthropic C# SDK first used `2026-10-21` there.